Enterprise Frontier Safeguards (EFS) is in beta and is made available under your agreement with Anthropic. Examples of that agreement are the Internal use only terms, the Commercial Terms of Service, and the Service Specific Terms. EFS itself is the Zero Data Retention offering for eligible organizations that use Claude's most capable models, such as Claude Fable 5.2.